**I need a check that runs on my agent's tool calls as actual code, to log them or stop bad ones. What do I use in the Claude Agent SDK?**

Use hooks. They run deterministic logic on tool calls, whether you want to audit, block, or transform them. The Claude Agent SDK gives you two routes: callbacks passed through the `hooks` parameter, or shell scripts defined in `settings.json` and loaded via `settingSources`. Both can run side by side, as in this Python setup:

```python
from claude_agent_sdk import ClaudeAgentOptions, HookMatcher

async def log_bash(input_data, tool_use_id, context):
    print(input_data.get("tool_input", {}).get("command", ""))
    return {}  # no decision, normal permissions apply

options = ClaudeAgentOptions(
    setting_sources=["project"],  # loads hooks from .claude/settings.json
    hooks={"PreToolUse": [HookMatcher(matcher="Bash", hooks=[log_bash])]},
)
```

To block a call, a `PreToolUse` callback returns `hookSpecificOutput` with `permissionDecision` set to `"deny"`.